**`valid: true` is not a synchronization guarantee**

`valid: true` in a marketplace validation report from the Plugins API (Claude Enterprise only) means `marketplace.json` is well-formed and `plugin_errors` is empty. The check is narrower than a real synchronization. Validation applies only the content checks that a synchronization starts with, and it runs no content scan. A plugin with no reported errors can therefore still fail or be skipped once the marketplace synchronizes. Files that the scan cannot check are one case: validation raises no error for them.